**Q: Just checking: if we run the EFS storage on behalf of our customers, it's our company that has zero data retention, and our staff can open flagged content?**

Yes on both counts. In the "you manage" option of Anthropic's Enterprise Frontier Safeguards zero data retention (EFS ZDR), the company building on Claude stores the safety data and reviews Safety Cases, the potential risks flagged by automated safety monitoring, on its customers' behalf. Your team can access the flagged inputs and outputs, and your company is the party that has EFS ZDR. For each customer, this option means less setup than managing the storage and reviews itself.